**Q: Zoom plugin, high-volume meeting architecture. What are the main pieces, and what handles a request to create a meeting?**

There are three parts: a command path, a webhook ingress path and a recovery path. A create request travels the command path. In the High-Volume Meeting Platform use case of the Zoom plugin, a partner-built Claude plugin in Anthropic's knowledge-work-plugins repository, an API Gateway feeds a Command Service, and that service works with four components:

- Idempotency Store
- Token Broker
- Zoom REST API
- Outbox / Queue

The other two parts have separate jobs. Webhook ingress takes in events and ends at the Meeting State Store, and recovery holds the components that retry, reconcile and replay.